Agent identity is the access model in which Claude acts under its own accounts, set up by an admin and tied to a workspace or channel, rather than under any one person's credentials. Anthropic calls it the foundation of the access model for Claude Tag, the product that places Claude in shared Slack channels. Under agent identity, Claude posts in Slack as the Claude app, opens pull requests as the Claude GitHub App, and queries a data warehouse under an admin-provisioned service account.